A Claude Managed Agents deployment can be looked up in Terraform by its agent, by an inclusive earliest creation time, by an inclusive latest creation time, by whether archived deployments count, or by status. These five optional filters are `agent_id`, `created_at_gte`, `created_at_lte`, `include_archived` and `status`, and they sit inside `find_one_by` on the `anthropic_beta_deployment` data source of the public beta Anthropic Terraform provider.

```hcl
data "anthropic_beta_deployment" "recent" {
  find_one_by = {
    created_at_gte = var.since
    status         = "active"
  }
}
```